**Q: I assumed everything an MCP server offers has to be a tool. Should "give me the text of this document" be a tool too?**

It doesn't have to be, because tools aren't the only thing a Model Context Protocol (MCP) server can define. Servers can also define resources, and the two have different jobs: resources expose data, while tools perform actions.

To choose between them, ask whether the client wants to fetch information or wants something done. Returning a document's text is a fetch, so a resource is the right fit. The same is true for returning a list of the available documents. Keep tools for operations in which the server carries out an action. A resource plays a role similar to a GET handler in an HTTP server.